An Anthropic MCP tunnel, which links Claude to a private MCP server, has a Docker Compose quickstart. For someone who wants that quickstart driven all the way from its start to its finish, the Claude marketplace lists a plugin with a command that does this. The command is:

```
/create-docker-mcp-tunnel
```

It comes with the plugin called MCP Tunnels.